Client-side fallback is SDK middleware that resends a refused Claude Messages API request to the next model in your list. On Amazon Bedrock it is in beta for eight models: Claude Fable 5.1, Mythos 5.1, Fable 5, Mythos 5, Opus 5.5, Opus 5, Sonnet 5.5, and Haiku 5.5. The list leaves out Claude Fable 5.2, Mythos 5.2, Opus 5.6, and Sonnet 5.6. Amazon Bedrock (bedrock-runtime) is a separate entry with its own set of models.